A developer working on a school timetable app in Claude Code notices that Claude sometimes draws on detailed, current API guidance although she typed no command. She wants to know what brings it in.

That guidance is the `claude-api` skill, an Agent Skill bundled with Claude Code, and it has three automatic triggers. One is code that imports an Anthropic SDK: `anthropic` for Python, or `@anthropic-ai/sdk` for TypeScript and JavaScript.

```python
import anthropic
```

Another is a request that Claude help build, debug or optimize something with the Claude API, an Anthropic SDK or Claude Managed Agents (beta). The third is adding, modifying or tuning a model reference or a Claude feature in a file. Those features are prompt caching, adaptive thinking, compaction, tool use, batch, files, citations and memory. Changing the model reference in her timetable generator is therefore enough to activate the skill.